Three workspaces hold the Claude projects at a ski resort: lift-status alerts, lesson booking and a trail-map helper. The engineer who looks after them wants one terminal session that can tidy members and workspaces for all three, yet her everyday login only covers one of them.

A usual sign-in with `ant`, the Claude Platform command-line tool, works in a single workspace. An admin sign-in carries the `org:admin` scope, and it can make changes across the entire Claude Console organization. She requests it with the `--admin` flag, after unsetting any API key variable so that the token gets used:

```bash
unset ANTHROPIC_API_KEY
ant auth login --profile admin --admin
```

This only works for a person who holds the admin role in the organization. The sign-in also turns `admin` into the CLI's active profile, including in her other shells, until she switches back.